**Q: `/readyz` on my Claude Code self-hosted Agent Proxy returns 200, so its connection to Anthropic must be healthy right now. Or am I missing something?**

A 200 can lag behind reality. The readiness check is this command, run on the proxy's machine:

```bash
curl http://127.0.0.1:8081/readyz
```

It answers 200 once Anthropic has accepted a heartbeat from the proxy. After heartbeats start to fail, though, it can go on answering 200 for up to 90 seconds. One 200 therefore doesn't prove that heartbeats are succeeding at this moment. A 503 that lasts is something to look up among the Agent Proxy's errors.